Every night, a fantasy-sports app runs automated tests that start dozens of sessions in which agents cooperate on lineup suggestions. The developer who maintains the tests wonders whether a cleanup step is necessary, or whether the conversations vanish when a test finishes.

A cleanup step is needed if the conversations should go away. In Claude Managed Agents (beta, header `managed-agents-2026-04-01`), a session is a stateful resource, and its transcript persists until you delete it. That holds for sessions that use multiagent orchestration, where one agent coordinates with others.

Multiagent orchestration is also not eligible for zero data retention (ZDR). There is one exception: self-hosted Managed Agents under Legacy ZDR. The developer should therefore have the nightly job delete the test transcripts that it no longer needs.